Claude Code's extension components load at different times, according to Anthropic's May 14, 2026 article on large codebases. CLAUDE.md context files load every session. Hooks, scripts that run at key moments, are triggered by events. Skills, packaged instructions for specific task types, load on demand when relevant. Subagents load when invoked. Plugins, language server protocol (LSP) integrations and MCP servers are always available once configured. Two qualifications apply: LSP is accessed through the plugin layer, and subagents are a delegation capability rather than a configured extension point.